**What statuses can a feature in the MCP spec have? Can something be half active, half deprecated?**

A feature of the Model Context Protocol (MCP) specification has one of three states: Active, Deprecated, or Removed. It is always in exactly one of them, so there is no mixed status.

Active means that the feature is part of the Current specification revision, and implementers are expected to build it according to its normative requirements. Deprecated means that it is still in the specification but scheduled for removal. Removed means that it has been deleted from `draft` and will be absent from the next Current revision. For an Active protocol message, capability, or transport, you simply implement what its normative requirements say.